**Q: New to this. Once I've sent Claude a message, I only need to send my follow-up, right? The server remembers the chat?**

No. The Anthropic Messages API is stateless, as the evaluation in the July 2, 2024 Claude Cookbook guide on retrieval augmented generation notes. Stateless means one request carries nothing over to the next.

To hold a multi-turn conversation, include the full conversation history in every request. That history has two parts: the earlier user messages and the earlier assistant messages, meaning Claude's own replies. On a second turn, for example, you send your first question, Claude's answer to it, and your follow-up together. If you send only the newest message, Claude has none of the previous exchange to work from.